Web domain restrictions have no single release status across Claude Platform, because the status follows the API. In the Messages API they are Available. In Claude Managed Agents they are in Beta and require the `managed-agents-2026-04-01` header. In both cases the feature consists of an `allowed_domains` or `blocked_domains` list that controls which sites the `web_search` and `web_fetch` tools can reach, and it covers all models.